A chess club secretary wants a print that longtime players will smile at and that visiting parents, who have never played, will still enjoy. She is unsure how obvious the nod to the game should be.

The canvas-design skill from Anthropic's anthropics/skills repository gives Claude a standard for this. The skill embeds a reference to the user's topic inside the art, and it says the reference must be refined so that it enhances the work's depth without announcing itself. Someone familiar with the subject should feel it intuitively, while others simply experience a masterful abstract composition.

To explain the idea, the skill uses a musical comparison: "Think like a jazz musician quoting another song - only those who know will catch it, but everyone appreciates the music." The club's players are the listeners who know the tune.